**Two Google Cloud offerings, two Python clients**

Song suggestions for a karaoke-bar app come from Claude, and a new developer has pasted in `from anthropic import AnthropicVertex` from an older project because both projects "use Google Cloud". The bar's owner signed up for the offering that Anthropic manages.

That import belongs to the other offering. The Anthropic Python SDK pairs each Google Cloud offering with its own client and pip extra:

| Offering | Client | Install |
| --- | --- | --- |
| Claude Models on Google Cloud (Google managed) | `AnthropicVertex` | `pip install "anthropic[vertex]"` |
| Claude Models on Google Cloud (Anthropic managed) | `AnthropicGoogleCloud` | `pip install "anthropic[google_cloud]"` |

The karaoke app therefore needs the second row:

```python
from anthropic import AnthropicGoogleCloud
```

`AnthropicGoogleCloud` is in beta. It takes a workspace ID, which the developer either passes to the constructor as `workspace_id` or sets in the `ANTHROPIC_GOOGLE_CLOUD_WORKSPACE_ID` environment variable.